A test in Marco's recipe app had been failing because a teammate wrote a property attribute with bad arguments. After an SDK upgrade the test passed, although nobody had fixed the mistake, and Marco wanted to know whether his checks still caught it.

Anthropic PHP SDK version 1.21.0 (2026-12-14) explains the change. From that version, a `#[Constrained]` attribute with invalid arguments no longer made `fromArray()` on a `StructuredOutputModel` throw when the property's value was not an array. `StructuredOutputModel` is the SDK's structured output helper, and 1.21.0 made `fromArray()` look up a property's class only for array values.

The attribute is still wrong. Building the schema from the class still threw in 1.21.0, so Marco should have a test build the schema from each model class instead of counting on `fromArray()` to expose invalid `#[Constrained]` arguments.